Governance and audit work on Claude calls for records that software can pull: what activity took place, who the users are, and which chats, files, projects, and sessions in Claude apps exist. The Compliance API supplies those records programmatically. Before writing an integration, check which type of credential you hold and which scopes it has been granted, since those two properties fix its reach. Claude Console customers get activity events through the Activity Feed, and the content and directory data belong to the Claude Enterprise coverage.